`scan-secrets.sh`, stored in `hooks/scripts/security/`, is the script that the `enterprise-devops` example plugin runs to scan for secrets before file writes. The plugin is the advanced example in the plugin-structure skill of Anthropic's plugin-dev plugin for Claude Code. The script is wired to the `PreToolUse` event as a command hook with matcher `"Write|Edit"` and a timeout of 30:

```json
{
  "matcher": "Write|Edit",
  "hooks": [
    {
      "type": "command",
      "command": "bash ${CLAUDE_PLUGIN_ROOT}/hooks/scripts/security/scan-secrets.sh",
      "timeout": 30
    }
  ]
}
```